The usage dashboard at a support-software startup shows a strange row: one message from their Ruby agent reports zero input tokens and zero output tokens. It appears each time the agent condenses its history, and the developer on call suspects a logging bug.

That row is the compaction response from the Anthropic Ruby SDK's beta tool runner, produced after `#compact_before_next_turn` under the `compact-2026-09-04` beta. Compaction replaces the conversation's messages with a summary. The response has `stop_reason: :compaction`, and the summary is in `message.content.first.content`. Its top-level `usage.input_tokens` and `usage.output_tokens` are 0, because what the compaction cost is reported in `usage.iterations`.

```ruby
runner.each_message do |message|
  if message.stop_reason == :compaction
    puts message.content.first.content
    puts message.usage.iterations
  end
end
```

The dashboard should read `usage.iterations` for these messages instead of the top-level counts.